When a job has several pieces, a Claude Team or Enterprise user can describe all of it in a single conversation. Claude then opens one thread per piece, works through the threads at the same time, and comes back with the items that require the user's attention. This way of working is the new version of Claude projects, available as a public beta on those two plans.